Each morning, a game developer starts Claude Code and explains the same engine quirks to her performance-tuning helper. She keeps a scratch file of notes and pastes it in, because yesterday's discoveries don't carry over. The helper is a custom subagent, a specialized assistant with its own context window, and its optional `memory` frontmatter field gives it persistent memory, which enables learning across sessions.

The field takes a scope, and there are three values: `user`, `project`, and `local`. She adds one line to the YAML frontmatter at the top of the subagent file:

```yaml
---
name: perf-tuner
description: Finds and explains frame-rate problems
memory: project
---
```

For files in `.claude/agents/` or `~/.claude/agents/`, Claude Code normally detects an edit within a few seconds, and the next delegation uses the updated definition.